Incognito chats on Claude Team and Enterprise plans are retained for 30 days for safety. They can be retained longer in accordance with the organization's data retention policy. This holds even though an incognito chat is a temporary conversation that isn't saved to the user's chat history or to Claude's memory.